**I run a code-review chat and a casual brainstorming chat, both on Claude Fable 5.2. Which one can use the "treat that answer as done" lines?**

Those lines come from the Prompting Claude Opus 5.5 guide, and they tell the model to consider an earlier answer finished and think about the new message. If the code-review chat needs Claude Fable 5.2 to keep re-examining what it said before, leave them out there. The brainstorming chat is a candidate, but only after a test: check whether the model still points out its own mistakes with the lines in place. In Anthropic's testing at `high` effort, Claude Fable 5.2 became far less likely to do so.